The report template of the initiating-coverage skill in Anthropic's anthropics/financial-services repository prints a citation line under each of its two relative valuation tables. The trading comparables table credits FactSet, company filings and the firm's estimates:

```
Source: FactSet, company filings, [Firm Name] estimates.
```

The precedent transactions table names Capital IQ in place of FactSet:

```
Source: Capital IQ, company filings, [Firm Name] estimates.
```

`[Firm Name]` is a placeholder for the research firm issuing the report.